During debugging or an incident, Claude needs errors, metrics, and logs, which it gets when an admin connects a tool like PagerDuty, Datadog, or Sentry with read access. In Claude Tag this is the monitoring category. Recurring reports and charts posted in the Slack thread in reply to data questions come from read access to Redshift, Snowflake, or BigQuery, which belong to the data warehouse category of connectors.